"Write an API response: request req_2abc3def has an invalid email." A prompt this short tells Claude the situation to report and says nothing about layout. With structured outputs, the Claude API feature that holds a response to a JSON schema, the layout travels in a different part of the request. In the Anthropic Python SDK, the content description is the user message, and the format comes from the Pydantic class passed as `output_format`.

```python
from pydantic import BaseModel

client = Anthropic()


class Metadata(BaseModel):
    request_id: str


class APIResponse(BaseModel):
    status: str
    metadata: Metadata


response = client.messages.parse(
    model="claude-opus-5-6",
    max_tokens=1024,
    output_format=APIResponse,  # format
    messages=[
        {
            "role": "user",  # content
            "content": "Write an API response: request req_2abc3def has an invalid email.",
        }
    ],
)
```